A team has its own meaning for "shipped" and its own way of phrasing the prompts that start a retro discussion. Those two conventions should hold in every sprint's draft, and Claude Cowork can carry them over cycle after cycle. The way to get that continuity is to take the retro working folder, where the template and prior retro are kept, and create a project from it.